**PHP dev here. Docs examples say `tool_use_id`, but what do I call it when denying a tool call in Claude Managed Agents?**

In PHP the parameter is `toolUseID`. It belongs to the `user.tool_confirmation` event, which approves or rejects a tool call in a Claude Managed Agents (beta) session. Give it the ID of the tool call event, and set `result` to `"deny"` to reject the call or `"allow"` to approve it.

The ID field's capitalization varies by SDK: `toolUseId` in Java, `toolUseID` in PHP, and `ToolUseID` in C# and Go. C# and Go also capitalize `result` as `Result`. For comparison, a denial in Python uses the snake_case names:

```python
client.beta.sessions.events.send(
    session.id,
    events=[
        {
            "type": "user.tool_confirmation",
            "tool_use_id": event.id,
            "result": "deny",
        },
    ],
)
```